Yan Ting Hossain types fast and often misspells commands. Once she hit Enter on a mistyped slash command in Claude Code and a different, similar-looking command ran, which was not what she meant to do.

Version 2.1.236 of Claude Code changed that. Pressing Enter on a slash-command typo now produces a report of the problem, and the closest fuzzy match is not run. The same happens when the command exists but is unavailable in the current session.

Shortcuts she uses on purpose keep working. Prefixes of a command still run, and so do aliases. On 2.1.236, Yan Ting can keep typing abbreviated command names, and when she makes a real typo Claude Code tells her so, and she can correct it and press Enter again.